`auth.type` identifies which kind of authentication settings a request to the Claude API's beta Update a Credential endpoint (`POST /v1/vaults/{vault_id}/credentials/{credential_id}`) is sending. It takes one of three values: `"mcp_oauth"`, `"static_bearer"` or `"environment_variable"`. The value must match the current type of the vault credential, because that type can't be changed. For a static bearer credential, the body names the same type:

```json
{
  "auth": {
    "type": "static_bearer",
    "token": "NEW_TOKEN"
  }
}
```